If a custom tool throws while your C# client runs it for a Claude Managed Agents (beta) session, the call still gets a result. Catch the exception, describe it in text such as `$"{call.Name} failed: {ex.Message}"`, and send that text as the result's content, bearing in mind that the agent is its reader. The property that flags the result as a failure is `IsError`:

```csharp
// in the catch block, with exception ex
var result = new BetaManagedAgentsUserCustomToolResultEventParams
{
    CustomToolUseID = call.ID,
    Content = [new BetaManagedAgentsTextBlock { Text = $"{call.Name} failed: {ex.Message}" }],
    IsError = true,
};
```